A DevOps contractor is writing setup notes for a client who uses the Claude API. One step changes the organization's identity federation settings, and she needs to tell readers where the credential for that step comes from.

The Claude API's Federation endpoints, which manage workload identity federation (WIF), require an OAuth access token carrying the `org:admin` scope. Such a token has two possible origins. One is the `ant` login command with the scope named explicitly:

```
ant auth login --scope org:admin
```

The other is a workload identity federation rule. Her notes can list both routes as valid for any of the endpoints, whether the step concerns federation issuers, federation rules or the workspaces attached to a rule. She also adds a warning that an Admin API key cannot stand in for the token, because the Federation endpoints do not accept Admin API keys.